A backend engineer usually likes quick replies from Claude Code, and his settings file says `"fastMode": true`. Today he is starting a long refactor where speed doesn't matter to him, and he doesn't want the higher per-token cost. His workaround has been to edit the file before such sessions and edit it back afterward.

The `CLAUDE_CODE_DISABLE_FAST_MODE` environment variable is the better fit. It switches off fast mode, Claude Code's faster and more expensive-per-token mode, for one session. The `fastMode` key cannot override it, so his saved `true` can stay where it is while the variable keeps fast mode off. The same rule explains a common puzzle: if fast mode refuses to come on despite `fastMode: true`, check whether that variable is set for the session.